The context window on the Claude API holds carried-over thinking in two cases. One is thinking from earlier requests of the turn in progress. The other is thinking from earlier turns on a model that keeps it, such as Claude Opus 5.5. Both are billed as input. On a model that strips earlier-turn thinking, such as Claude Haiku 4.5, the stripped blocks use none of the window and are not billed.